# Review comments: a plan for unattended MCP authorization

A developer submitted a plan for a Model Context Protocol (MCP) client that runs with no user present. The plan cited SEP-1046, the MCP proposal on the OAuth client credentials flow, in four places.

**Claim 1: "SEP-1046 is Final, so it is our requirements document."**
This needs a correction. The Standards Track proposal, created by Darin McAdams on 2025-07-23, is kept as a historical record. Protocol changes after finalization are missing from it. Please cite the current MCP specification and its changelog for requirements.

**Claim 2: "Client secrets would violate the proposal."**
They would not. SEP-1046 allowed client secrets over HTTP Basic authentication so that existing systems stay compatible. JWT (JSON Web Token) Assertions as per RFC 7523 were the recommended option, but not the only one.

**Claim 3: "mTLS is the third client credentials option."**
There was no third option. SEP-1046 left mTLS (mutual TLS) out, along with everything else besides JWT Assertions and client secrets. Separately, the proposal asked the specification to say that it defines a baseline and that implementers may implement authorization scenarios beyond those defined, and it asked for an overview explaining when each flow applies. That wording does not add mTLS to the list of two.

**Claim 4: "We will follow the proposal's own security rules."**
On security implications, SEP-1046 points to the existing OAuth security guidance. The plan should reference that guidance directly.